A second-year law student at a housing clinic opens a generated case memo and cannot tell which sentences are solid and which are shaky. She wants to know where to spend her checking time. Claude for Law School Clinics, the `legal-clinic` plugin in Anthropic's `claude-for-legal` GitHub repository, addresses this by flagging confidence inline. Its skills place bracketed markers, such as `[UNCERTAIN: specific reason]` and `[VERIFY: claim — check source]`, directly in the output. These let students and supervising attorneys see where the scaffold is uncertain and where it is asserting something. The rule for reading them is simple: every marker is a prompt to verify, and nothing marked is trusted. When the student reaches a bracket in her memo, she treats it as a task to complete before anyone relies on that passage.